At base rates, one million input tokens plus one million output tokens comes to $12 on two Claude models, at $2 for the input and $10 for the output. Those two are the legacy Claude Sonnet 5 and the current Claude Sonnet 5.6. The same usage comes to $24 on Claude Opus 5.6 ($4 / $20) and $48 on Claude Fable 5.2 ($8 / $40). Claude Haiku 5.5 starts from $0.10 for input and $0.50 for output per million tokens.